**Adding twelve report runners to one allowance**

Ingrid, an Owner at a shipping company on Claude Enterprise, is about to let twelve department heads run their own Claude usage reports. She assumes that each will get a separate allowance and that her admin team's reporting won't be touched.

That assumption is wrong for delegated access to smart reports, which lets non-admins run reports on assigned groups, departments, or cost centers. Reports run by delegates count toward the organization's monthly smart reports limit, the same one that covers reports from admins and owners. Delegates also share the same limit on reports running at once.

Each report a department head runs therefore uses part of the common monthly limit, and twelve people starting reports together draw on one shared concurrency limit. Ingrid should weigh both when deciding how many people to add in **Manage access**.